# Decision guide: which AWS hosts does Claude Desktop on 3P need?

Claude Desktop on third-party (3P) lists three AWS inference providers with different hostnames. Find the one that you configured, then open its hosts on your perimeter firewall.

**If the provider is Amazon Bedrock**, inference goes to `bedrock-runtime.<region>.amazonaws.com` and model discovery goes to the control plane at `bedrock.<region>.amazonaws.com`. Three conditions change these names:

* `inferenceBedrockBaseUrl` is set: its host takes over inference.
* That setting holds your own gateway's host and devices run Claude Desktop 19.28495.1 or later: the gateway host replaces the model discovery host as well, except on devices that use an Amazon Bedrock API key.
* The region is an AWS GovCloud region (`us-gov-*`): the app uses `bedrock-runtime-fips.<region>.amazonaws.com` and `bedrock-fips.<region>.amazonaws.com` automatically in place of the standard hosts.

Depending on the sign-in method, Bedrock also needs STS or IAM Identity Center hosts.

**If the provider is Amazon Bedrock Mantle**, allow `bedrock-mantle.<region>.api.aws` for inference, or the host of `inferenceBedrockBaseUrl` when that is set.

**If the provider is Claude Platform on AWS**, `aws-external-anthropic.<region>.api.aws` serves inference and the model list. Then ask whether devices use AWS sign-in or AWS profiles. Only in those cases add:

```text
sts.amazonaws.com
sts.<region>.amazonaws.com
oidc.<sso-region>.amazonaws.com
portal.sso.<sso-region>.amazonaws.com
```

The `sts` hosts issue temporary AWS credentials, and the other two handle IAM Identity Center sign-in. `<sso-region>` is the region where IAM Identity Center is turned on, which isn't necessarily the workspace's region. For that sign-in, the browser also has to reach your AWS access portal, such as `*.awsapps.com`, and your external identity provider if IAM Identity Center uses one.